A developer building a florist's order-taking agent is drawing a diagram of which credential travels where: his app calls a server on his desk, and that server calls Claude. He had pencilled in one key for both arrows.

Self-hosted Claude Managed Agents uses two. For model calls, the server uses a Claude API key created in the Claude Console; it replaces the `sk-ant-...` placeholder on the `ANTHROPIC_API_KEY` line of the Compose stack's `.env` file. Applications calling the self-hosted server send a separate server API key, `CMA_SERVER__API_KEY`, generated with `openssl rand -hex 32`.

The names overlap on the client side. For the `ant` CLI, `ANTHROPIC_API_KEY` holds the server API key:

```bash
export ANTHROPIC_BASE_URL=http://127.0.0.1:8400
export ANTHROPIC_API_KEY=$(grep '^CMA_SERVER__API_KEY=' .env | cut -d= -f2)
```

He keeps `docker compose` commands in a different terminal from these exports.